**`ANTHROPIC_BEDROCK_MANTLE_BASE_URL`**

`ANTHROPIC_BEDROCK_MANTLE_BASE_URL` overrides the URL that Claude Code uses for Mantle, the Amazon Bedrock endpoint that serves Claude models through the native Anthropic API shape. It is meant for a custom endpoint or a gateway. Without the override, Claude Code constructs the Mantle URL from the AWS region, and it resolves that region with the same precedence it applies for Amazon Bedrock.

```bash
export ANTHROPIC_BEDROCK_MANTLE_BASE_URL=https://your-gateway.example.com
```